**What does a successful memory store deletion look like on the wire? I want to mock it in tests.**

A successful call to the Claude API's beta Delete a Memory Store endpoint, `DELETE /v1/memory_stores/{memory_store_id}`, returns status 200 with JSON of this shape:

```json
{
  "id": "id",
  "memory_store_id": "memory_store_id",
  "type": "memory_store_deleted"
}
```

The values shown for `id` and `memory_store_id` are placeholders. In a real response, both hold the deleted store's `memstore_...` identifier. The object is a `BetaManagedAgentsDeletedMemoryStore`, and its `type` is `"memory_store_deleted"`. Write your assertions against `memory_store_id`, because `id` is deprecated. A real call to this endpoint permanently deletes the store with its memories and memory versions.